`keepAlive` is the time in milliseconds that a task's results stay available after completion in SEP-1686, the Model Context Protocol Tasks proposal created 2025-10-20 (experimental tasks in the `2025-11-25` specification). The proposal warns that results may persist longer than the original request took to execute. For sensitive operations, requestors should carefully weigh the security implications of that extended retention, and they may want to fetch results promptly and ask for shorter `keepAlive` durations.